A freelance developer named Tomasz is building a booking tool for a chain of yoga studios that run classes over Zoom. He has one app registered and wonders whether he can keep debugging with it once paying members start to sign in.

The Zoom plugin's "Testing & Development Environment" guide, in Anthropic's knowledge-work-plugins repository, says no: "Always create separate apps for development and production." The two apps serve different purposes. The development app is for testing and debugging, and the production app is for live users. Each has its own Client ID and Secret.

Tomasz goes to the Zoom Marketplace at https://marketplace.zoom.us/ and creates one app for testing and a second for live deployment. The guide's example names are "MyApp - Development" and "MyApp - Production". He then uses environment variables to switch between them.